Microsoft Purview Information Protection is what organizations use to classify files with sensitivity labels (MIP labels), for example Confidential. When members upload Word, Excel, PowerPoint, or PDF files to a claude.ai chat or project, Anthropic's Compliance API can return the labels those files had at upload. Anthropic reads each label from the file itself, so nothing has to be configured in Microsoft Purview. Anyone who can edit a file can change or remove its label values before uploading it. Labels are in beta for Claude Enterprise organizations, and some organizations don't get them.